A game developer on Windows has Claude Code work in a git worktree, a separate working folder for the repository. During the session Claude Code starts a local server there. On leaving, he asks for the worktree to be removed, yet the folder has sometimes stayed on disk.

Claude Code 2.1.286 changed the order of steps behind this. The `/exit` command has a Remove worktree option, and that removal now runs after Claude Code stops the servers and shells it started in the worktree. On Windows, those servers and shells could keep the folder from being deleted.

On 2.1.286 he runs the command and chooses Remove worktree:

```
/exit
```

Claude Code stops its servers and shells first, then removes the worktree. The change covers the ones that Claude Code itself started there.